The Sessions API request is in the trace, yet the Managed Agents turns are not. A Messages API request is there too, with nothing about each model run inside it. This pattern in Claude's OpenTelemetry data is what a setup with only Anthropic SDK tracing produces. Agent turns and per-request model runs are recorded by API tracing, and seeing them means turning API tracing on.